`grant_required`, a 400 error code from the Admin API's External Storage requests, means Anthropic's approval for customer-owned storage with Enterprise Frontier Safeguards (EFS, in beta) doesn't cover the request. First check that an Organization Admin has accepted the EFS and Enterprise Data Controls terms. Then ask your Anthropic account team for the approval and send the request again. A new approval can take a short while to reach the API, so a request sent right afterward can still return `grant_required`. Resend it, and contact the account team if it keeps happening.